"Is ten the safe number, or twelve?" The tech lead at a coworking space operator wants a fixed quota for how many instruction folders the Claude-based community manager tool may load together.

For Agent Skills, which are folders of instructions that Claude selects by name and description, the answer comes from measurement. The organization's evaluation suite, its set of representative test queries, should be used to measure recall accuracy: how often Claude picks the right Skill. The lead adds a Skill, say one for meeting-room credits, runs the suite, and compares the results with the previous run. Once performance degrades, the team stops adding. This works because every Skill's name and description competes for attention in the system prompt. Whatever the measurements show, a Claude API request still supports no more than 20 Skills.